# How to Look for Patterns with the `/explore-data` Skill

Anthropic's knowledge-work-plugins repository includes a data analyst plugin, and that plugin's `/explore-data` skill gives Claude four pattern discovery techniques for an unfamiliar dataset.

**Characterize each numeric distribution.** The skill names six shapes:

- A normal distribution is bell-shaped, with mean and median close together.
- A right-skewed one has a long tail of high values, common for revenue and session duration.
- A left-skewed one has a long tail of low values and is less common.
- A bimodal one has two peaks, which suggests two distinct populations.
- A power law has few very large values and many small ones, common for user activity.
- A uniform one has roughly equal frequency across the range and is often synthetic or random.

**Examine time series.** Look for a trend (sustained upward or downward movement), seasonality (weekly, monthly, quarterly or annual repeats), day-of-week effects (weekdays against weekends), holiday effects (drops or spikes around known holidays), change points (sudden shifts in level or trend) and anomalies (individual points that break the pattern).

**Find natural segments.** Locate categorical columns with 3-20 distinct values and compare metric distributions across those values. Look for segments whose behavior differs significantly, and test whether each segment is homogeneous or contains sub-segments.

**Explore correlations.** Compute a correlation matrix for all pairs of metric columns, and flag any pair with |r| > 0.7 as a strong correlation to investigate, where r is the correlation coefficient. Check for non-linear relationships too, such as quadratic or logarithmic ones. The skill instructs Claude to say explicitly that correlation does not imply causation.